**The trigger layer**

The trigger layer of the monitoring loop in Claude Academy's AI-native SDLC playbook is what sets a run going. It can be a scheduled workflow in GitHub or GitLab, a webhook from the existing monitoring stack, or a cron job inside the network. Claude runs stateless, either as a non-interactive step on a CI runner or as an Agent SDK service in a sandboxed container. Because the run is stateless and non-interactive, a loop can begin and end without anyone starting it.